The final step of stage 1, Default Attack Surface Reduction, in the attack-surface-analysis skill of Anthropic's Claude Security plugin for Claude Code is titled "Write the handoff and give the report." It tells Claude to write three outputs: the findings/ folder, inventory.md and handoff.md. All three follow the layout given in the skill's SKILL.md and are kept on local disk only. The stage's report itself is delivered as Claude's final message.